**Risk register: open conversations on the day we switch to Claude Opus 5.6**

Background: when a thinking block is sent back to Claude Opus 5.6 through the Messages API, a prefix check verifies that the `system` prompt, `tools`, and earlier messages are unchanged. By default, a failure returns a "bound to a different conversation" 400 error.

| Risk | Conversations exposed |
|---|---|
| An edit already sits in the history | Any open conversation whose code changed earlier turns |
| The migration needs an edit | Any open conversation where the move calls for a change, such as a changed tool definition |
| Old thinking blocks get checked | Conversations that began on Claude Opus 5.5, Claude Sonnet 5.5, or Claude Sonnet 5.6 |

**Exposure by origin.** Claude Opus 5.5 and Claude Sonnet 5.5 might accept edited history with no error, so their conversations can hide edits that Claude Opus 5.6 rejects, even for blocks created before the switch. Claude Sonnet 5.6 enforces the append-only rule already, and earlier turns must also stay unchanged across the model change. Claude Opus 5, 4.8, 4.7, 4.6, 4.5, 4.1, and Claude Sonnet 5 never run the check; a conversation arriving from them fails on an edit only once it holds blocks from a model with preserved thinking, Claude Opus 5.6 being one.

**Mitigation A.** Let the conversation finish on its current model, with none of the migration changes applied.

**Mitigation B.** Have the API drop the failing blocks. On every remaining request, send `anthropic-beta: thinking-binding-controls-2026-08-01` and set `block_binding` to `{"prefix_mismatch_behavior": "drop_block"}` inside `thinking`. Residual risk: the request succeeds without the reasoning those blocks held, and dropping blocks can raise output tokens. Record B as a stopgap only.